**Self-check: four exercises on Linked billing**

Linked billing is a beta feature of Claude Platform. A customer approves an operator's app, which creates a connection between the customer's Claude organization and one of the operator's user profiles, and the operator then bills Claude API requests to that customer. Try each exercise before reading its answer.

**1. A company resells API access and creates a customer's user profile without `access_type`. What did it get, and what should it have sent?**
It got an `application` profile, the result of omitting the field. A reseller adds `"access_type": "passthrough"`, the other of the two types, to the create request.

**2. A customer-paid request carries the customer's profile ID. A developer sets `metadata.user_id` to `dana@example.com` so that Anthropic knows which employee sent it. Is this right?**
The field is correct and the value is not. `metadata.user_id` identifies the person within the customer's company, and it takes an opaque ID. Names, email addresses and phone numbers are never to be sent in it.

**3. A connection has `billing:attribution`, and the customer approves `billing:attribution` once more. What does the app update after the code exchange, where it trades the approval code for tokens?**
Only the access token. The exchange hands back the connection ID that the app already holds, together with a new access token.

**4. The same customer later approves a different set of scopes. Is the stored connection ID still good?**
No. Approving other scopes ends the earlier connection and its OAuth tokens. The exchange makes a new connection, so the app saves the new ID and the new OAuth tokens.